Gamma, the visual communication platform listed on the Claude Marketplace, is connected natively to Claude. Its listing states what that connection is meant to give teams: they can go "from conversation to a client-ready deck in one motion." The starting point is the conversation, and the end result is a presentation ready for a client.